**Base44 and Claude: a company profile**

Base44 is a vibe-coding platform, a service that lets anyone build full stack applications and websites regardless of technical ability. At one end of its customer base are small businesses with no developers; at the other are companies building full SaaS products. Examples of what small businesses can make include a digital storefront and a shift-management application for restaurant staff.

Anthropic profiled the company on July 15, 2026, in a customer story titled "Working at the frontier: Why Base44 trusts Claude Fable 5 with their most challenging engineering work." Its central figure was Yoav Orlev, Base44's first employee and its Head of Product, who had watched his team build on every Claude model since Sonnet 4. According to the story, Claude models have powered Base44's app generation engine since it launched in early 2025.

Small and medium-scope features always shipped quickly at Base44. Changes to the platform's core that touched multiple interdependent parts were slower, because before Claude Fable 5 they had to wait for one of the top three engineers or a specialist to free up. The story named two such bottlenecks. One was the native mobile infrastructure, which only engineers with mobile expertise could change. The other was the system prompt, which exists in hundreds of permutations. These depend on whether a person is on a first app or a fifth, whether that person is a free user or a subscriber, and the category and features of the app.

As of July 2026, the team aimed to turn Base44 from a tool that builds apps into one that also helps people manage and grow what they have built. Base44 Superagents, public by then, run workflows around those apps.